# How to proceed when Claude API outputs seem impossible to grade

Consider a product that uses the Claude API to draft marketing copy. The team wants lower spend and says that quality is a matter of taste.

**1. Look again for a cheap judgment.** Golden answers allow a diff. A short rubric lets a person score each output. An automated checker can confirm that JSON validates, required fields exist or tests pass. Pick whichever costs least for the workload, and fall back to a model-graded judge, which is itself API spend, only when nothing cheaper exists. If none of these can be provided, do not invent a grader.

**2. Add measurement.** If the application does not log `response.usage`, add that first. The change counts as a free win, and without usage and cost reports it is how everything afterwards gets measured.

**3. Apply the free wins.** Prompt caching, input and output token hygiene, loop hygiene and batch processing lower spend without lowering quality. They can ship as diffs measured on cost alone, labelled as such, or stay proposals if no spend is approved. A person can compare a handful of real answers before and after as a gate.

**4. Hold the tradeoffs.** Effort, budgets and model choice exchange cost for intelligence and need eval evidence. With no outcome check they remain unapplied proposals, and the manual spot-check cannot clear them. The same holds for a project whose eval misses the code path in question.

**5. Run the effort sweep in cost-only mode.** Use the usual matrix of configurations and drop the pass-rate column. For every task, lay out the outputs at each effort setting next to one another so that a person can judge the quality. State in the report that the cost-only mode ran.